`modernize-assess <name>`, a command of the Code Modernization plugin for Claude Code, reports a legacy system's inventory, complexity, debt and security, along with a recommended pattern. Run as `assess --portfolio <parent-dir>`, it surveys many systems and ranks them on one page. The next command, `modernize-map <name>`, shows the structure as an interactive map of dependencies, data flow, entry points and business flows.